**The machine has a role, but sessions have no credentials**

Wei gave her EC2 runner hosts an instance profile with Amazon Bedrock access, and sessions still can't authenticate. Weeks earlier she had blocked sessions from the cloud metadata endpoint, the service that hands an instance profile's credentials to software on the machine.

The two choices conflict. In Claude Code self-hosted environments (public beta, Team and Enterprise plans), Claude Code runs inside the session. If sessions are denied the metadata endpoint outright, credentials served from it don't reach Claude Code either.

Wei can keep the block by switching to a file-based web identity, which doesn't depend on that endpoint. Examples are IAM Roles for Service Accounts (IRSA) on Amazon EKS and a Workload Identity Federation credential file. Such an identity also renews itself. Code in the session can read the credential file, so the identity should hold only the narrow model policy or role.